A web agency maintains a PHP storefront and a Ruby booking site for the same client, and both need Claude through the client's Azure account. The developer wants to know what to install, and how the Ruby site can sign in with an Azure identity.

For Claude in Microsoft Foundry, PHP installs Anthropic's SDK together with Guzzle:

```bash
composer require "anthropic-ai/sdk" "guzzlehttp/guzzle:^7"
```

Ruby installs the `anthropic` gem:

```bash
bundle add anthropic
```

Microsoft Entra ID authentication in Ruby works by passing the client a token provider, which supplies the client with Entra ID tokens. The provider in Anthropic's Microsoft Entra authentication example obtains its tokens from the Azure CLI. If the agency uses that provider for the booking site, it must install the Azure CLI too.